The team behind a university library's catalog assistant inherited a kubeadm cluster. To let its pods call the Claude API, a developer has to tell Anthropic who signs the cluster's tokens, and nobody remembers the address.

That address is the OIDC issuer URL, which Workload Identity Federation (WIF) on Claude Platform needs when registering the cluster as a federation issuer. The cluster reports it in its discovery document:

```bash
kubectl get --raw /.well-known/openid-configuration | jq -r .issuer
```

As a prerequisite, the Kubernetes API server must have the `--service-account-issuer` flag configured. Most distributions set it by default, and kubeadm clusters typically use `https://kubernetes.default.svc.cluster.local`, so that is the likely answer here. A developer without direct access to the API server configuration can ask the platform team to confirm the value.